Why do most developers end up running a remote MCP server when a local one would be simpler? Authentication is the answer given by Anthropic's mcp-server-dev plugin. An OAuth flow needs somewhere to send the redirect, and with a real hosted endpoint to return to, redirects, token storage and token refresh work cleanly. This reasoning appears in the auth reference that ships with the plugin's `build-mcp-server` skill, published in the claude-plugins-official repository on GitHub.